# Decision guide: which Claude Code setting fits the need?

Every key in this guide can go in any Claude Code settings file: user (`~/.claude/settings.json`), project (`.claude/settings.json`), local (`.claude/settings.local.json`) or managed, meaning deployed by your organization. One value carries an exception, described below the table.

| If you want to | Use |
| :- | :- |
| Have Remote Control connected from the moment a session starts | `remoteControlAtStartup` |
| Pick a desktop notification or a terminal bell for finished tasks | `preferredNotifChannel` |
| Set which cloud environment `claude --cloud` uses by default | `remote.defaultEnvironmentId` |
| Choose how long the main conversation's prompt cache lives | `promptCacheTtl` |
| Prevent the compaction summary from being written in the background ahead of a full context | `precomputeCompactionEnabled` |
| Tone down or disable spinner, shimmer and flash effects | `prefersReducedMotion` |
| Clear the grayed-out suggestions from the input box | `promptSuggestionEnabled` |
| Exclude gitignored files from the `@` file picker | `respectGitignore` |
| Run a `!` shell command without Claude responding afterward | `respondToBashCommands` |

The exception involves `remote.defaultEnvironmentId`. When the value is a self-hosted environment ID, recognizable by its `ccpool_` prefix, only three places count: user settings, managed settings and the `--settings` flag. A team that commits such an ID to `.claude/settings.json`, or a developer who puts it in `.claude/settings.local.json`, has chosen a file Claude Code does not read it from.

Some of these keys sound close but cover separate things. `promptCacheTtl` is about cache lifetime, whereas `precomputeCompactionEnabled` is about background summary writing. Likewise, `remoteControlAtStartup` concerns Remote Control, and `remote.defaultEnvironmentId` concerns cloud environments for `claude --cloud`.